While writing Terraform for an existing Slack channel, a developer at a chess-coaching app is told that the channel runs on a restricted runner pool. Nobody on the team has the pool's identifier, and she's about to leave that setting blank.

Claude Tag requires the value here. When a channel or workspace stores a restricted runner pool, `environment_id` must be set to that pool's ID, which starts with `ccpool_`. Leaving it out would clear the ID, and the apply would fail with `runner_pool_restricted`.

The ID is easy to look up. The data source for one channel, `anthropic_beta_claude_tag_slack_channel`, returns it in `settings.environment_id`, and `anthropic_beta_claude_tag_slack_workspace` does the same for a workspace. She copies the value into `environment_id` in the resource's `settings`. The Claude Tag API is a beta for Claude Enterprise organizations only.